**PHP, Managed Agents: which class describes a remote MCP server by URL, and where does it go?**

Use `Anthropic\Beta\Agents\BetaManagedAgentsURLMCPServerParams`. Build it with `::with()`, giving it a `name` and a `url`, and put it in the `mcpServers:` array of `$client->beta->agents->create()`, part of the beta Managed Agents API in the Claude PHP SDK:

```php
use Anthropic\Beta\Agents\BetaManagedAgentsURLMCPServerParams;

$mcpServers = [
    BetaManagedAgentsURLMCPServerParams::with(
        name: 'github',
        url: 'https://api.githubcopilot.com/mcp/',
    ),
];
// pass to agents->create() as mcpServers: $mcpServers
```

Leave credentials out of this declaration. Auth belongs in a vault, the credential store that a session attaches when it is created. This form needs PHP SDK 1.0.0 or later, since earlier versions require a `type:` argument on most `::with()` calls.